A drone hobbyist's question is declined, so a flight-help chatbot sends "Sorry, let me reword that" as the next turn of the same server-held conversation. That is the wrong move on message threads, the Claude Platform beta (header `message-threads-2026-08-12`) in which continue requests send only new messages.

Once a response has `stop_reason: "refusal"`, the thread should not be continued. The API might already hold the refused turn, and no continue request can take it out. The chatbot should send its own copy of the conversation in a new request with `"thread": {"type": "create"}`, `system`, and `tools`, either omitting the turn that led to the refusal or replacing it with the reworded one.

One exception exists. If the refused response contains a `compaction` block, what was refused is the conversation summary. The API stored nothing in that case, and this procedure doesn't apply.